`update`, on the Anthropic Rust SDK's beta accessors for Managed Agents session resources, deployments, vaults, vault credentials and memory stores, always sends an HTTP `POST`. It does not use PUT or PATCH. The target is the object's own path, with no extra segment, so updating a vault calls `POST /v1/vaults/{vault_id}` and updating a deployment calls `POST /v1/deployments/{deployment_id}`.

```rust
// VaultUpdateParams, POST /v1/vaults/{vault_id}
client.beta().vaults().update(vault_params).await
// DeploymentUpdateParams, POST /v1/deployments/{deployment_id}
client.beta().deployments().update(deployment_params).await
```